`policy_violation_investigation` and `csae_report` are reason codes that explain why content was preserved on Claude Platform. They were documented on July 10, 2026, alongside a sample payload and an example of filtering. The same update made clear that an automated safety pipeline initiating a preservation produces an event just as a human reviewer does. Both codes belong to the `cmek_preserve` events (CMEK content preservation) of Access Transparency.